**Q: We've been tracking the On-Call Kit's three weekly metrics for a while, but I still can't say how good Claude's triage is during an incident. Am I missing a metric?**

You've found a gap that Anthropic's `eval/replay.md` openly acknowledges. On-call health, the rubber-stamp fraction and the "bad change escaped" counter don't capture how well Claude triages within an incident. The file says that question is partly judgment ("what fraction of this investigation did the human still have to do?") and starts out as vibes. When you need a number, use the replay protocol, which re-runs triage on resolved holdout incidents with blinded input and grades the diagnoses in a fresh context. The three metrics are tracked every week regardless.